Forty links arrive in a weekly email to the developers of a language-tutoring app, and nobody can tell which of them should affect the roadmap. The email's author wants fewer headings, each making a point.

The prompt in the Field monitor quickstart for Claude Managed Agents is written to produce that shape. It tells the agent to cluster posts by theme, not by source, and to name each cluster after its claim or shift. The prompt's own example prefers "inference-time scaling beats more params for reasoning" over "5 papers about o-series models". Every cluster then gets three parts:

- a one-paragraph synthesis
- the 2-3 strongest sources
- a "so what" line saying whether this changes how a builder should do something today, or is lab-only

That last line is where the tutoring team would look for roadmap consequences.